**Being the lawyer people want to ask**

To be the lawyer colleagues want to ask, and avoid being the one they route around, a triage reply has to skip the lecture a product manager never requested. In practice that means a plain "fine" with no inventory of checks when nothing is wrong, and a clear account of the problem and its remedy when something is. Anthropic's claude-for-legal repository gives Claude this fast, direct and helpful style in the product-legal plugin's `is-this-a-problem` skill.